On Claude Sonnet 5.5, the thinking type `between_tools` produces a response with no thinking beforehand. Send it in place of `"disabled"`, at `low`, `medium` or `high` effort (the token-spending level); `xhigh` and `max` return a 400 error. Effort is also fixed for the conversation in this mode, as a per-message `output_config.effort` at a different level returns a 400 error. A Python Messages API example:

```python
client = anthropic.Anthropic()

response = client.messages.create(
    model="claude-sonnet-5-5",
    max_tokens=4096,
    messages=[{"role": "user", "content": "List three uses for a hash map."}],
    thinking={"type": "between_tools"},
    output_config={"effort": "medium"},
)
```